**Q: Custom Bedrock endpoint in Claude Code. Which env var? Same one for Mantle?**

They are two separate variables. `ANTHROPIC_BEDROCK_BASE_URL` overrides the Amazon Bedrock endpoint URL that Claude Code calls. Set it when you have a custom Amazon Bedrock endpoint or when you route Bedrock traffic through an LLM gateway.

The Amazon Bedrock Mantle endpoint has its own override, `ANTHROPIC_BEDROCK_MANTLE_BASE_URL`. Choose the variable that matches the endpoint whose URL you want to replace. Both can go in your shell or under the `env` key of a settings file:

```json
{
  "env": {
    "ANTHROPIC_BEDROCK_BASE_URL": "https://bedrock-gateway.example.com",
    "ANTHROPIC_BEDROCK_MANTLE_BASE_URL": "https://mantle-gateway.example.com"
  }
}
```